Anthropic-hosted deployments on Microsoft Foundry offer Claude's web fetch tool, for retrieving webpages and PDF documents, through the Messages API on all models. They are free of the version restriction on Azure-hosted deployments, which support only `web_fetch_20250910`. Newer versions such as `web_fetch_20260318` are supported. That version's dynamic filtering, where Claude runs code to filter fetched content, is available with Claude 4.6 and later models and Claude Mythos Preview.

```json
{"type": "web_fetch_20260318", "name": "web_fetch"}
```